**An old cost-saving limit that carries over**

To trim cluster costs, a recruiting-analytics firm once capped its sandbox traffic gateway at `512Mi` of memory. Its upgrade of self-hosted Claude Managed Agents from 0.17.0 copies the same values file forward.

That cap is too low. With less than `1Gi`, the egress gateway on Kubernetes can run out of memory and cut off the sandboxes. When upgrading from 0.17.0 or earlier, set `egress.gateway.resources.limits.memory` to `1Gi` in either of two cases: the sandbox values file has a lower limit, or the upgrade passes `--reuse-values`.

```yaml
egress:
  gateway:
    resources:
      limits:
        memory: 1Gi
```

The firm matches the first case, so it edits the copied sandbox values file, such as `cma-values.yaml`, before running `helm upgrade`.